**Where the key ID goes when fetching an API key's details**

To get information about one API key in a Claude Platform organization, place the key's ID at the end of the URL and send a GET request. For a key whose ID is `apikey_01BcDeFgHjKmNpQrStUvWxYz`, the address is:

```
https://api.anthropic.com/v1/organizations/api_keys/apikey_01BcDeFgHjKmNpQrStUvWxYz
```

That last segment is the string path parameter `api_key_id`. The route belongs to Retrieve API Key, an Admin API endpoint that only works with an Admin API key.